A legal operations analyst with no law license has been asked to prepare a first draft of AI rules for his company, and he wonders whether he can put it to use himself. The policy-starter skill in the ai-governance-legal plugin, from Anthropic's claude-for-legal repository, checks the Role under `## Who's using this` in the practice profile, the file that describes the team. When the Role is Non-lawyer, it adds this line under the draft's header:

"If you are not a licensed attorney, solicitor, barrister, or other authorised legal professional in your jurisdiction, bring this draft to your attorney contact ([name from practice profile]) before using any of it. This is a starting draft for their review, not a policy you can adopt."

His next step is therefore to take the draft to the attorney named there.